Priya maintains a small billing library and notices that new functions keep landing without tests. She wants a helper that writes tests when fresh code appears and also when she asks about one module. The AI-Assisted Agent Generation Template, part of the agent-development skill in the plugin-dev plugin (GitHub repository anthropics/claude-plugins-official), contains a sample for this case. Its identifier is `test-generator`, and the file is saved as `agents/test-generator.md`. The `whenToUse` field, which becomes the agent file's `description`, names both triggers she needs:

```
Use this agent when the user asks to generate tests, needs test coverage, or has written code that needs testing. Typical triggers include proactive test generation after the assistant writes new functions, and an explicit user request for tests on a specific module. See "When to invoke" in the agent body.
```

The first trigger covers new functions, and the second covers her direct requests.